A developer at a freight brokerage is scoping a script that will give Claude, working in Slack, access to the company's shipment tracking service. Before promising a date, she needs to know whether her company can use the interface at all and whether it is generally available.

The interface is the Claude Tag API, which lets a company's own systems add credentials to a Claude Tag Bundle and rotate their secrets. A Bundle holds credentials for outside services so that Claude can work with those services from Slack. Three conditions shape her plan. The Claude Tag API is in beta. Its beta header is `experimental-claude-tag-2026-10-21`. It is available to Claude Enterprise organizations only, so her first check is whether the brokerage is one. In the Python SDK, the credential calls sit under `client.beta.organization.claude_tag.bundles.credentials`.